"Flag substantial modification" is a guardrail in the `/ai-inventory` skill of Anthropic's claude-for-legal ai-governance-legal plugin. It tells Claude to prompt the user to re-run `/ai-inventory classify` whenever an AI system is modified beyond configuration. The skill's reason is that modification can change role, which is the organization's position for that system under the EU AI Act: provider, deployer, importer, distributor, authorized representative or product manufacturer.